Why might a plugin still be listed after a request to remove it? One reason applies to Claude Enterprise organizations with a customer-managed encryption key. Before a library marketplace plugin can go away, its skills must be pulled out of claude.ai, and that step cannot happen without the key. During a key outage the removal can therefore be refused, leaving the plugin in place. The Plugins API reports this on `DELETE /v1/organizations/plugins/{plugin_id}` as status `400` with the code `cmek_key_disabled`, and restoring the key clears it.